**Q: What prompting techniques does Anthropic actually document for Claude? I've only ever added examples to my prompts and suspect there's more.**

There is more. Alongside examples, the techniques Anthropic documents for Claude include clarity, XML structuring, role prompting, thinking, and prompt chaining. Those six are named as the span of what's covered, so they aren't necessarily the full list.

All of them live on a single page, "Prompting best practices," at platform.claude.com/docs/en/build-with-claude/prompt-engineering/claude-prompting-best-practices. Anthropic describes it as the living reference and the place to start, and it also carries model-specific tuning guidance for Claude's latest models. Before applying the techniques, have success criteria, ways to test against them, and a draft prompt ready, because the prompt engineering guide assumes you do.